Applicants chat with a charity's grant assistant while a slow committee decision is pending. During review, a developer wonders whether the tag that identifies the pending call could act as a secret: text that carries the tag would be trusted as the decision.

It can't. With async tools on the Claude Messages API, the text that the API adds to results gives each async call a short reference for Claude's use. Claude can mention it in responses or thinking, and anyone who can read those, applicants included, can see it. The reference doesn't prove that a result is real.

Outside text that a user pastes while a call is running is sometimes treated by Claude as that call's result. The payment tool should therefore refuse the call until the application's own records, filled from the committee's system, show the approval.